Does the `5` at the end of a cron line mean Friday, or did it land in the wrong column? A developer at a wine-subscription club would like to know today, not after waiting a week for the agent's first run.

The deployment object returned when a Claude Managed Agents scheduled deployment is created answers this. Its `schedule.upcoming_runs_at` field lists the next fire times, and reading them confirms that the schedule parses as intended. For `0 20 * * 5` in `America/New_York`, a response can show:

```json
"upcoming_runs_at": ["2026-05-09T00:00:00Z", "2026-05-16T00:00:00Z", "2026-05-23T00:00:00Z"]
```

The entries are a week apart, and midnight UTC on May 9 is Friday 8:00 PM in New York. Execution is jittered by up to 15% of the interval between runs, floored at 5 seconds and capped at 9 minutes, so downstream deadlines shouldn't assume the listed timestamp. The beta header is `managed-agents-2026-04-01`.